**Q: We've shipped web widgets for years and are now adding Zoom Contact Center to both our site and our phone apps. I assume both follow the same script-based approach?**

They do not. The Contact Center Integration guide in the partner-built Zoom plugin for Claude treats a website embed and a native mobile integration as separate surfaces with different approaches. For the website embed, it says to use campaign/web SDK scripts with readiness gating. For native mobile, it says to use Android/iOS SDK service lifecycle patterns. A team covering both would apply scripts and readiness gating on the site, and the Android and iOS SDK lifecycle patterns in the phone apps. The guide also lists a third surface, a Contact Center app in the Zoom client.